Citation hallucination and jurisdiction-specific variations are the kinds of edge case that can turn up when a legal team pilots Claude, and the people responsible for the rollout should learn of them while they are fresh. To bring such cases to light quickly, Anthropic's Claude for legal adoption roadmap suggests scheduling a check-in with the pilot teams every week during the Pilot phase.